While tidying an inherited script, a platform engineer at a Claude Enterprise retailer finds that its plugin lookup sends `anthropic-beta: ce-plugins-2026-09-01`, and she wonders whether the line can go. For the Get Plugin Version endpoint of the Claude Plugins API, that beta header is accepted but not required, so the script works with it in place and can also drop it. One rule applies to removal: a request without the beta header must send the `anthropic-version` header. Her trimmed request looks like this:

```bash
curl https://api.anthropic.com/v1/organizations/plugins/$PLUGIN_ID/versions/$VERSION \
    -H 'anthropic-version: 2026-10-21' \
    -H "Authorization: Bearer $ANTHROPIC_API_KEY"
```

The Plugins API serves Claude Enterprise organizations only, and excludes those with HIPAA readiness enabled.